A REFUTED [GOAL] line in the claims ledger of the math-proof plugin's siege skill records that the headline goal was disproved, and it ends the run only when the problem itself posed that claim. The outcome differs on an open-ended task, where the judge sub-agent selected the goal on its own in round 1. There, the plan brief tells the judge to treat the refutation as a reason to replace the goal and continue.